**Will backoff fix an invalid cursor?**

*Our client retries failures with exponential backoff. It has been looping on `The page parameter is not a valid cursor for this request.` from the Claude Compliance API local session endpoints. Wait longer?*

Waiting changes nothing, because this is a 400 `invalid_request_error` and the request itself has to be fixed. Take the `next_page` value from the previous response and send it as `page` exactly as you received it, with no edits. Send it to the same endpoint and the same session that issued it. On the messages endpoint the cursor is also tied to the `order` it was issued for, so keep that unchanged.

An expired cursor is a separate error with its own message, and its fix is to restart without a `page` parameter.